**Is 10 minutes the most that a call can take, retries included?**

*I'm sizing a job queue around the Anthropic Go SDK and assumed that `client.Messages.New()` always returns within 10 minutes by default.*

That assumption is unsafe, because the default limits are counted per attempt and not per call. There are two of them, both 10 minutes:

- An attempt at a non-streaming Messages request times out after 10 minutes.
- On any request to the Claude API, the default HTTP client waits no longer than 10 minutes for the response headers.

The SDK retries timeouts on methods such as `client.Messages.New()`, up to two times by default, and each attempt gets these limits again. For a ceiling on the entire call, pass a context that has a timeout.